Balancing intelligence and cost was Rakuten's goal when deciding which model should handle which work. As of July 2026, the team of Yusuke Kaji, General Manager of AI for Business, tracked two measures together: cost per task and task completion ratio. Smaller models kept the jobs where added capability would not change the outcome. The others went to Claude Fable 5, which Kaji said needed less hand-holding and accomplished more with fewer tokens and fewer wrong turns.